# True or false: restricting Claude Code features behind an LLM gateway

Each statement concerns Claude Code sessions routed through an LLM gateway, a service an organization runs to forward requests to its model provider. Managed settings are the administrator-controlled settings delivered to developer machines.

**"The right managed settings keys make a gateway session eligible for the HIPAA configuration."**
False. Gateway sessions aren't eligible. The keys restrict features for those sessions, but eligibility stays the same whichever keys are set.

**"The keys reproduce everything the HIPAA configuration changes."**
False. One gap is cloud sessions, which no managed key can turn off. Another concerns the processes Claude Code starts: the HIPAA configuration strips Anthropic credentials from these child processes, and no settings key exists that does only that.

**"`CLAUDE_CODE_DISABLE_NONESSENTIAL_TRAFFIC` can replace the keys."**
False, and administrators should not use it that way. The variable disables some of the same features, leaves WebFetch running, and stops the auto-updater as well.

**"A developer can check whether managed settings reached their machine."**
True. Running `/status` in Claude Code opens a view with a **Status** tab. With managed distribution, the `Setting sources` line there includes managed settings. A base URL line, for example `Anthropic base URL`, displays the gateway's address. If the tab has no base URL line, the gateway configuration didn't arrive on that machine.